**I'm paging through my organization's External Storage with the Claude API and figured I'd just send `page=2`, `page=3` and so on. Is that how it works?**

No, `page` is not a page number here. The List External Storage endpoint (`GET /v1/organizations/external_storage`, in beta) paginates with an opaque cursor, a string that you copy from one response into the next request without interpreting it.

Make the first call without `page`. Read `next_page` from the response and pass that value as `?page=` on the following call. Keep going until `next_page` is null, which means no more results remain.

```bash
curl "https://api.anthropic.com/v1/organizations/external_storage?page=$NEXT_PAGE" \
    -H 'anthropic-version: 2026-10-21' \
    -H 'anthropic-beta: efs-2026-10-01' \
    -H "Authorization: Bearer $ANTHROPIC_API_KEY"
```

In this command, `$NEXT_PAGE` holds the previous response's `next_page` value.